Reviewing a colleague's pull request, platform engineer Ingrid sees a TypeScript Model Context Protocol (MCP) client built with only a name and a version. The colleague assumes that it will work out the protocol version with each server by probing it, without any setting.

That assumption does not match the TypeScript MCP SDK (2.0.0 or higher). The option that controls this is `versionNegotiation`, and the SDK's default mode is `'legacy'`. The probing behavior belongs to the `"auto"` mode, which has to be requested explicitly in the second argument of the constructor:

```typescript
import { Client } from "@modelcontextprotocol/client";

const mcp = new Client(
  { name: "mcp-client-typescript", version: "1.0.0" },
  { versionNegotiation: { mode: "auto" } },
);
```

In `"auto"` mode, the `Client` probes `server/discover` and falls back to the `2025-11-25` handshake. The TypeScript "Build an MCP client" tutorial configures its client this way, and Ingrid asks her colleague to add the same option.